A finance analyst at a game studio asks each month how much Claude the company consumed and what it spent. Oleg, a backend developer, wants a Go job to load both sets of numbers into the studio's warehouse.

Oleg can use two beta methods from the organization analytics in the Anthropic Go SDK. `client.Beta.Organization.Analytics.Usage.List` calls GET /v1/organizations/analytics/usage, and `client.Beta.Organization.Analytics.Cost.List` calls GET /v1/organizations/analytics/cost.

```go
// usageParams is an anthropic.BetaOrganizationAnalyticsUsageListParams
usage, err := client.Beta.Organization.Analytics.Usage.List(ctx, usageParams)

// costParams is an anthropic.BetaOrganizationAnalyticsCostListParams
cost, err := client.Beta.Organization.Analytics.Cost.List(ctx, costParams)
```

In this snippet `client` is the SDK client and `ctx` is a `context.Context`. The type of `usage` is `*pagination.ReportPageCursor[anthropic.BetaAnalyticsUsageItem]`, and the type of `cost` is `*pagination.ReportPageCursor[anthropic.BetaAnalyticsCostItem]`. Any function that receives these results must declare `ReportPageCursor` rather than `PageCursor`.